**Q: I keep seeing WorkOS in the Claude marketplace and honestly don't know what the company does. What is it?**

According to its Claude marketplace listing, WorkOS is an enterprise-identity platform. The listing describes it as "trusted by leading AI and SaaS companies" for seven things: SSO (single sign-on), Directory Sync, AuthKit user management, RBAC (role-based access control, covering roles, permissions and groups), FGA, Vault and audit logging. That description of its customers is the listing's own claim. WorkOS appears in the marketplace because of its official connector, which lets you manage a WorkOS workspace from Claude in plain language and is backed by the same API that powers the WorkOS Dashboard.